**Runbook entry: sorting 400 responses from a long-running Claude Sonnet 5.6 agent**

*Applies to:* an agent that calls `claude-sonnet-5-6` through the Claude API, keeps a multi-turn history, and returns the model's thinking blocks with later requests. Thinking blocks carry the model's reasoning, and adaptive thinking is always on for Claude Sonnet 5.6.

*First step.* Place the failure in one of two families. Anthropic names these causes of a 400 error on Claude Sonnet 5.6:

1. A setting in the request, such as forced tool use, prefill or sampling parameters.
2. An edit to an earlier turn, in a conversation whose thinking blocks are being sent back.

*Check the history.* Compare the earlier turns in the rejected request with the same turns as they were previously sent. Look for any job that shortens old tool output, rewrites an old user message or tidies past replies. When such a job ran and thinking blocks went along with the request, suspect the second family. The reason these edits can be rejected is laid out on the "Preserved thinking" page: https://platform.claude.com/docs/en/build-with-claude/preserved-thinking.

*Check the settings.* If the history is unchanged, inspect how the request was configured. For an agent, start with forced tool use, meaning a request that obliges the model to call a tool. Claude Sonnet 5.6 can answer that setting with a 400. Look next at prefill and sampling parameters, bearing in mind that these three are examples and other settings may also be involved.

*Record for the handoff.* Note which family matched and attach the rejected request, so the agent's owner can reproduce it.